Splitting customer traffic by whether it contains protected health information (PHI) happens at the organization level for companies offering Enterprise Frontier Safeguards (EFS) on Claude Platform. PHI traffic stays where it is, in the current organization, which remains without EFS. Traffic free of PHI runs through another organization, one that isn't the company's internal organization. This second organization's setting is **Customer use**.